Worried that teachers would be interrupted mid-lesson by login prompts, Carmen planned to make access tokens for her school gradebook connector last for months. The districts she serves connect their staff to it from Claude automatically, after an administrator sets things up.

Long lifetimes aren't needed here. The districts use Enterprise Managed Auth, a feature of Claude Team and Enterprise plans in which Claude presents a signed JWT, the identity assertion, and the authorization server answers with an access token. When that token expires, Claude exchanges a new assertion without any user interaction. A short lifetime such as one hour works, and the teacher has nothing to click.

Carmen sets the lifetime to one hour and includes `expires_in` in the token response. She issues no refresh token for this grant, while still issuing refresh tokens in the interactive OAuth flow.